**We keep each Agent SDK session ID in our own database next to the user record. To show one session's details, I've been calling `list_sessions()` and searching the results for the matching ID. Is that the intended way?**

It works, but there is a cheaper call for this case. When your app already holds the session ID and needs metadata for that single session, the Claude Agent SDK for Python offers `get_session_info()`, which costs less than listing everything in the project.

```python
from claude_agent_sdk import get_session_info

info = get_session_info(session_id, directory=DEMO_DIR)
print(info.summary)
```

Pass the stored ID first, and set `directory` to the project directory the conversation ran in (`DEMO_DIR` above). Save `list_sessions()` for views that show many sessions, such as a sidebar. Both functions need `claude-agent-sdk` v0.1.51 or later.